Three blank fields stand between a translation agency's glossary builder and the Claude API. The service has a SPIRE identity, SPIRE's OIDC Discovery Provider (the helper that publishes the trust domain's JWT signing keys) has a public URL, and the developer must tell Anthropic whose tokens to trust.

That record is a federation issuer, part of Workload Identity Federation. It can be entered in the Claude Console wizard or sent to the Admin API:

```json
{
  "name": "spire-prod",
  "issuer_url": "https://oidc-discovery.prod.example.com",
  "jwks": { "type": "discovery" }
}
```

`name` labels the issuer, `issuer_url` holds the discovery provider's public URL, and `jwks` selects `discovery` mode. No keys appear in the record. Anthropic requests `/.well-known/openid-configuration` from that URL, reads the `jwks_uri` in the response, and follows it to retrieve the trust domain's signing keys. This mode depends on the provider being reachable from the public internet.